**Tools in the Pinegap plugin**

The Pinegap plugin for Claude, an AI-powered equity research platform, lists 18 tools on its Claude marketplace page. In the alphabetical order of the listing, they are `company-profile`, `competitive-landscape`, `earnings-price-reactions`, `executive-bios`, `health`, `latest-period`, `management-compensation-drivers`, `market-quote`, `podcast`, `primer`, `proxy-review`, `proxy-voting`, `red-flag-governance`, `stock-lookup`, `value-chain`, `watchlist-create`, `watchlist-list` and `watchlist-update`. The page gives the tools by name only.